**Streaming a session's events from Go**

To receive a Managed Agents session's events as a stream, a Go program uses the Claude API endpoint GET /v1/sessions/{session_id}/events/stream. The Anthropic Go SDK delivers it as an `*ssestream.Stream[anthropic.BetaManagedAgentsStreamSessionEventsUnion]`. Assign the call to one variable only, since no `error` accompanies the stream in the return values and a `stream, err :=` assignment would not match. The beta method to call is `client.Beta.Sessions.Events.StreamEvents`.

```go
// params is an anthropic.BetaSessionEventStreamParams
stream := client.Beta.Sessions.Events.StreamEvents(ctx, sessionID, params)
```